Marisol teaches third grade and has started pasting requests into a chatbot late at night. The results are hit or miss, and she worries that leaning on them could pull her away from the reasons she went into teaching.

The Claude Academy course "AI Fluency for pK–12 educators" is written for her position. It helps pK–12 educators and staff build practical skills for collaborating with AI, in a human-centered way, so that they can support student learning while staying true to their mission and values. The course is organized around the 4D Framework, a set of four competencies: Delegation, Description, Discernment and Diligence. By taking it, Marisol would see how that framework applies to common tasks in education, and she would finish by applying all four competencies to a real task from her own work.